Suppose a scheduled task runs in the cloud for a Claude Enterprise member. Its name, instructions, and run content are protected by the organization's key, yet nothing from the run is exported through OpenTelemetry. Export is likewise off for cloud Cowork sessions and for the cloud-run portion of a chat. Chats themselves use the organization's key on mobile, web, and Claude Desktop. This describes the unified Claude experience (chat plus Cowork) under customer-managed encryption keys (CMEK).